Daniel tracks AI spending for a consulting group whose staff build large decks. Adding up tokens from the main conversation seems to leave something out whenever Claude builds or inspects slides.

With a custom OpenTelemetry collector (Claude Enterprise, or direct-provider deployments on Amazon Bedrock, Google Cloud Vertex AI, Microsoft Foundry or an LLM gateway), Claude for M365 reports main-conversation calls as `agent.stream` spans. Certain requests that tools make by themselves get an `agent.subagent_stream` span instead, SpanKind `CLIENT`, one per request. They come from the visual check of a slide or document, a PowerPoint slide worker (which builds slides for `delegate_slides`), and the check behind Word's `explain_edits` tool.

A completed request carries `model`, `input_tokens` and `output_tokens`, so Daniel can sum those. Whether `max_tokens`, `cache_read_tokens`, `cache_creation_tokens` or `stop_reason` appears depends on the tool. On failure, `error.name` holds the exception class name.